Technical writer Delphine built a Claude Code skill that runs a shell command and pulls its output into the skill's context, a feature called dynamic context injection. On a coworker's machine the skill stops with `Shell command failed for pattern "..."`, and she had expected it to carry on without that output.

Claude Code shows this error for any skill that injects dynamic context, and a failed injected command aborts that skill's invocation. `/security-review` shows the same error when its git commands fail. The message quotes the command that failed, which tells Delphine what to fix.

A similar message has a different cause. `Shell command permission check failed for pattern "..."` fires before the command runs at all, when the command's permission check didn't allow it. Which check results abort depends on the permission mode, and `allowed-tools` can pre-approve a command in some cases.